**Q: Our summarization feature is going to production with heavy traffic. We prototyped on `claude-opus-5-6`. Is there a cheaper Claude model meant for this kind of volume?**

Claude Sonnet, model ID `claude-sonnet-5-6`, is the Claude API model to use for high-volume production workloads. It costs $2.00 per 1M input tokens and $10.00 per 1M output tokens. Your prototype model, `claude-opus-5-6`, costs $4.00 and $20.00, so Sonnet's per-token price is half on both input and output.

Select it through the `model` argument in the Python SDK:

```python
standard_response = client.messages.create(
    model="claude-sonnet-5-6",  # $2.00/$10.00 per 1M tokens
    max_tokens=16000,
    messages=[{"role": "user", "content": "Summarize this document"}]
)
```

At those rates, 1M input tokens plus 1M output tokens comes to $12.00 on `claude-sonnet-5-6`, against $24.00 on `claude-opus-5-6`.